A 3,000-character summary of what a Claude Managed Agents agent is for will not fit in its description, which stops at 2048 characters. A 300-character label is likewise too long for the human-readable name, whose range is 1 to 256 characters, so an empty name is also out of range. Behavioral instructions have far more space, up to 100K characters of system prompt. In `agents.create()`, these three limits apply to `description`, `name` and `system` respectively.